Akil — New York City, a Claude marketplace plugin for NYC public records, helps connect records to one another, according to its listing. The listing names four kinds of keys that it uses for this: addresses, tax-lot IDs, districts, and source-specific identifiers, meaning identifiers that belong to a particular record source.